**"Minimal, Precise Edits" in the docx skill**

"Minimal, Precise Edits" is a principle in the redlining workflow of the docx skill in Anthropic's claude-agent-sdk-demos repository. It tells Claude, when implementing tracked changes in a Word document, to mark only the text that actually changes. The stated reason is that repeating unchanged text makes edits harder to review and appears unprofessional. Each replacement is broken into four parts: [unchanged text] + [deletion] + [insertion] + [unchanged text].